**When Claude answers in text but a visual was wanted**

Rewording the request is the thing to try if Claude replies with plain text where a visual would have been preferred. "Do you know any chocolate chip cookie recipes?" can become "Show me a recipe for chocolate chip cookies." Wording matters because Claude judges from the question itself when to respond visually, and the user normally just asks in a natural way. For a recipe card specifically, web search has to be on and the platform has to be web or desktop. This is how visual content is triggered in the Claude apps.